Producing a PDF from HTML, from an image or from text is possible in Claude Desktop with three tools backed by the Avanquest PDF API. HTML input goes to `html_to_pdf`, images go to `img_to_pdf`, and text goes to `txt_to_pdf`. The plugin that supplies this set of into-PDF converters is the Avanquest PDF API Extension, an MCP (Model Context Protocol) server found in the Claude marketplace.